**How a member logs out of their own Claude Desktop sign-ins**

A member who wants to end their own sign-ins, for example after using Claude Desktop's SSH sessions to run Claude Code on a remote machine, can do it themselves at claude.ai. The place to go is **Settings > Account**, where every member is able to log out of the sign-ins that belong to them. To pick out the ones from Claude Desktop, look for the entries named **Claude desktop app**.